Samuel leads a team in its first month with Claude Code, and he has been asking developers in one-on-ones how often they keep the changes it proposes. The answers are guesses. The Claude API's Claude Code Usage Report (`GET /v1/organizations/usage_report/claude_code`, returning `BetaClaudeCodeUsageReport`) has actual counts for each UTC day.

Every record includes `tool_actions`, a map keyed by tool type, and each tool's entry holds two numbers:

```json
"edit_tool": {
  "accepted": 25,
  "rejected": 3
}
```

`accepted` is the number of tool action proposals that the user accepted, and `rejected` is the number that the user turned down. Both are counts rather than percentages, so Samuel calculates the rate himself. Here 25 of 28 proposals were accepted, about 89 percent. He repeats the calculation for other entries, such as `write_tool`, to compare tool types.